Nobody at a language-learning startup has decided yet which cloud will host production. The lead developer still has to choose a model today for a lesson-building agent that chats with teachers while lengthy audio generation jobs finish, and she wants a choice that survives any decision.

The behavior she wants comes from async tools in Claude Managed Agents, in beta with the header `managed-agents-2026-04-01`. Eleven models support it on all three platforms, namely the Claude API, Claude Models on Google Cloud (Anthropic managed), and Claude Platform on AWS:

* Claude Fable 5.2, 5.1, and 5
* Claude Opus 5.6, 5.5, 5, and 4.8
* Claude Sonnet 5.6, 5.5, and 5
* Claude Haiku 5.5

Any of these keeps her options open. The Claude Mythos models would not, since Claude Platform on AWS lists none for this feature. She then sets `async_tools` to `{"type": "enabled"}` when creating each session.